Linked billing, Anthropic's beta feature for billing a Claude API product's usage to the customer's Claude Platform organization, covers requests to `/v1/messages` and `/v1/chat/completions`. It applies only when the customer's organization and the product's organization both pay Anthropic directly. As announced on November 17, 2026, Message Batches and billable code execution can't bill the customer. Anthropic also notes that some other things aren't supported in beta.